**Questions and answers: Library content and teamwork in the Loopio plugin for Claude**

*What is the plugin?*
It is a Claude Marketplace plugin that connects Claude to Loopio, a platform for RFP (request for proposal) and proposal responses. Among other things, it lets users work with their Loopio content Library and their Loopio projects from Claude.

*What does "Effortless Evaluations" refer to?*
That is the name Loopio's listing gives to finding approved answers in Claude. According to the listing, the answers come from content that the team already trusts, and the aim is to put that knowledge in the team's hands.

*Which tools work with the Library?*
There are three: `search_library_entries`, `create_library_entry` and `update_library_entry`.

*Is the Library only searchable from Claude?*
No. Alongside the search tool, the plugin includes one tool named for creating a Library entry and another named for updating one. This matches the listing's statement that users can both access and manage their content Library.

*How does the plugin help a team share the work?*
The listing describes a capability called "SME Collaboration," where SME means subject matter expert. It covers three activities: browsing the team's Loopio projects, reviewing questions and entries, and coordinating workloads across the team.

*How do the two capabilities differ?*
"Effortless Evaluations" concerns content, namely locating an answer that has already been approved. "SME Collaboration" concerns coordinating people's work on Loopio projects.